**Welcome note for a new teammate: who approves our agent's tool calls**

Before you edit any agent definition, learn how approval works in Claude Managed Agents, because the answer changes with the kind of tool.

Every tool is governed by a `permission_policy`, and there are three types. With `always_allow` the call executes automatically. With `always_ask` the session pauses until our client approves or rejects the call. With `auto` the server looks at each call and runs it, denies it, or pauses it for approval. All three are available on the agent toolset, on MCP toolsets and on custom tools.

What you get when you set nothing:

| Kind of tool | Default | Consequence |
|---|---|---|
| Agent toolset (`agent_toolset_20260401`: built-in `bash`, `read`, `write` and others) | `always_allow` | Calls run with no approval |
| `mcp_toolset` (capabilities of a connected MCP server) | `always_ask` | Calls wait for approval |
| Custom tool (executed by our application) | `always_allow` | The call reaches us marked `allow` |

The first row surprises people. `auto` is the recommended policy for the agent toolset, yet it is never implied. If the toolset entry lacks `{"type": "auto"}`, a `bash` command simply runs.

On the second row, leave the default in place unless the user asks for fewer approvals. Moving an MCP toolset to `auto` does cut the number of prompts, at the price of calls going out to a third-party service with no one reviewing them.

The third row puts work on us. Anthropic does not execute a custom tool; our code does. So our handler must read the permission outcome on the call and act on it itself.